**I want to write my own integration with Claude and control everything myself. What do I use, and can it do more than return text?**

Use the Messages API, which Anthropic offers on the Claude Platform for accessing Claude's frontier models and building with full control and customization. It does more than plain text exchange.

Code execution lets you run Python code, create visualizations and analyze data within API calls. Structured outputs ensure that Claude's responses conform to a JSON schema that you supply. Tool use allows Claude to interact with hundreds of external tools and APIs, which widens the range of tasks it can perform.